# Frequently asked questions: configuring a Claude Managed Agents agent in TypeScript

**Where does the system prompt go?**
Pass it as the `system` string to `client.beta.agents.create`, next to `name`, `model` and `tools`. The Managed Agents methods are in the beta namespace of the `@anthropic-ai/sdk` package.

**Can one agent have both built-in tools and my own tools?**
Yes. The `tools` array accepts the built-in toolset entry, `agent_toolset_20260401`, and `type: "custom"` entries side by side.

**What does a custom tool entry contain?**
It has `type: "custom"`, a `name`, a `description`, an `input_schema` written in JSON Schema, and a `permission_policy`.

```typescript
import Anthropic from "@anthropic-ai/sdk";

const client = new Anthropic();

const agent = await client.beta.agents.create({
  name: "Code Reviewer",
  model: "claude-opus-5-6",
  system: "You are a senior code reviewer.",
  tools: [
    {
      type: "agent_toolset_20260401",
      default_config: { enabled: true, permission_policy: { type: "auto" } },
      configs: [
        { name: "web_fetch", enabled: false },
        { name: "web_search", enabled: false },
      ],
    },
    {
      type: "custom",
      name: "run_tests",
      description: "Run the test suite",
      input_schema: {
        type: "object",
        properties: {
          test_path: { type: "string", description: "Path to test file" },
        },
        required: ["test_path"],
      },
      permission_policy: { type: "auto" },
    },
  ],
});
```

**Why are the two web tools switched off here?**
Reviewing code does not call for the web. Turn `web_search` and `web_fetch` to `enabled: true` when the job reads live web data, such as today's prices.

**Is enabling them enough to reach a site?**
Not when the session's environment uses `limited` networking. In that mode both tools reach only the hosts named in `allowed_hosts`, and an empty list means no page and no search result comes back. Name each site that the job reads, and remember that a host on the list becomes reachable from the sandbox too.

**What does the `auto` policy do?**
A tool call under `auto` can pause for your approval. Answer `deny` when nobody is watching the run, and never approve every paused call.